**Questions and answers about Claude Code routines, as presented in "Stop babysitting your agents"**

*Which event was this talk part of?*
"Stop babysitting your agents" was listed as a session of Code w/ Claude 2026. Its listing includes a link to watch the recording.

*How close to a working routine did the session say its audience would get?*
Very close, by its own account. The description said people would walk out a single command away from their first Claude Code routine, and it named that command:

```
/schedule
```

*What did the session say a routine does?*
According to the description, a routine makes Claude Code "a proactive teammate". The behavior it gave to support that phrase was concrete: Claude Code reads the developer's repository and opens a pull request (a PR, meaning a proposed code change put up for review) before the developer has even opened their laptop.

*Was the talk a demonstration or a lesson in design?*
The description promised both. One routine was to be built in front of the audience end to end. Alongside that build, attendees were to learn three kinds of decision that the description said lie behind any routine: the trigger, the context and the steering.

*Whose claims are these?*
They come from the session's own description on the Code w/ Claude 2026 pages at claude.com. They describe what the talk set out to show and teach about routines in Claude Code.